**I believe `/zra/files` is the only upload endpoint in Zoom Revenue Accelerator and there's no multipart option. Can you confirm?**

Multipart upload is available. The Zoom Revenue Accelerator API has three POST endpoints related to file uploads:

```
POST /zra/files
POST /zra/files/multipart
POST /zra/files/multipart/upload_events
```

POST `/zra/files` uploads a file, and its operation ID is `UploadZraFile`. For multipart uploads, POST `/zra/files/multipart` uploads a multipart file, while POST `/zra/files/multipart/upload_events` initiates and completes a multipart upload under the operation ID `InitiateAndCompleteAMultipartUpload`. The summaries in the Zoom plugin's endpoint inventory still use the IQ name for the non-deprecated paths, as in "Upload IQ file" for `/zra/files`. The three matching paths under `/iq/files` are marked deprecated.